**Details that sensitivity label blocking leaves visible in listings**

Sensitivity label blocking, a beta on Claude Enterprise plans, keeps Claude from opening content that has a chosen Microsoft Purview label, but some details about that content still show. When Claude lists a SharePoint or OneDrive folder, a blocked file appears with its name, size, modified time, and link. When Claude opens an email that isn't blocked, the attachments are listed by name, type, and size, and a blocked attachment is included in that list.